Mid-Ohio Food Collective, Ohio's largest food bank, has staff outside engineering who prototype with Claude on their own and hand working ideas to the engineering team to ship. Anthropic's case study gives one example: the Director of Research and Nutrition built a feature that lets someone photograph what is in their refrigerator and pantry and get back healthy recipes they can make with what they already have. Engineering took her prototype to production in days.